A business-development manager needs a list of finished late-stage studies in one disease to compare with the trial she is assessing. Her forecast run may use web search, but it has no registry connector and no web fetch.

The Clinical Trial Forecast skill, in Anthropic's anthropics/life-sciences repository, keeps its registry queries in groups, listed in `registry/queries.json`. In a run like hers, the skill tells Claude to carry out a group's search by running a few web searches for the query's condition or drug together with its status and phase. Its example is:

```
<condition> phase 3 completed trial NCT
```

Claude is told to list only NCT ids (the registry's trial identifiers) that appear in the results. A trial that no result shows stays off the list. Web search alone cannot list a registry search completely, so her list is marked incomplete.